At a community radio station, the script that writes one-line song intros names `claude-3-haiku-20240307`, and a second script for weather blurbs names `claude-3-5-haiku-20241022`. Neither model is available on the Claude API anymore.

Claude Haiku 3 retired on Apr 20, 2026, and Claude Haiku 3.5 retired on Feb 19, 2026. Those dates apply to the Claude API, Claude Platform on AWS, Claude Models on Google Cloud (Anthropic managed) and Microsoft Foundry. Amazon Bedrock and Claude Models on Google Cloud (Google managed) set their own schedules.

The suggested model for both scripts is Claude Haiku 5.5, `claude-haiku-5-5`. The old requests deserve a review alongside the ID swap. Claude Haiku 5.5 returns a 400 for assistant prefill and for non-default sampling parameters, and on API version `2026-10-21` it rejects any sampling parameter value.